**Savings too small and scores too low to adopt**

Candidates that saved 10% to 14% against a required 15%, and passed 77.2% against a required 78.9%, failed on both counts. Those candidates were `low` effort, two prompt edits, and the two kinds of change combined, applied to Claude Sonnet 5 on tau2-bench retail. The starting setup, default effort with prompt caching at 79.5% and $0.062 USD a task, remained in place. This was the outcome of Anthropic's second search with `hillclimb`, from the Claude API skill.